**Signaling failure from a Ruby MCP tool**

When a tool written with the `mcp` gem, the Ruby SDK for the Model Context Protocol, needs to report that something went wrong, it returns its message as text content flagged as an error. The content is an array holding a hash with `type: "text"` and the message, and the flag is the keyword `error: true`. Both go to the constructor of `MCP::Tool::Response`:

```ruby
text = "Unable to fetch alerts for CA."
MCP::Tool::Response.new([{ type: "text", text: text }], error: true)
```